Keeping an Android app compatible across Zoom Meeting SDK releases comes down to three habits: fixing the SDK artifact at an exact version in Gradle, watching for enums and interfaces added between releases, and checking custom UI flows again whenever the SDK is updated. These appear as "Compatibility Practices" in the Android versioning and compatibility reference of the Zoom plugin's Meeting SDK skill, part of anthropics/knowledge-work-plugins.